The `agent.yaml` file of Reg Monitor, a Claude Managed Agent template for regulatory digests in Anthropic's claude-for-legal repository, contains a headless append. That append instructs the agent to prepend the work-product header defined in the deploying team's configuration. The README lists this among the adaptation steps and says to verify the header language with the general counsel (GC) before turning it on.